`watch` is the `gap_type` that the gap-surfacer skill in Anthropic's claude-for-legal regulatory-legal plugin assigns to forward-looking items: an ANPR (advance notice of proposed rulemaking), an RFI (request for information) or a proposed rule not yet final. It carries no compliance obligation today, and policy work waits for the final rule. Its `due:` value is a revisit date rather than a compliance deadline, typically the expected date of the NPRM (notice of proposed rulemaking) or a one-year horizon. No auto-reminder is sent; the item is re-evaluated when an NPRM drops or at the revisit date.